# Worked example: from three prompts to picker rows (Claude Agent SDK, Python)

Suppose an app on `claude-agent-sdk` v0.1.51 or later runs three short conversations and then shows them in a session picker, a list from which users choose a past conversation.

**Writing.** Each prompt goes through `query()` with the same project directory, `DEMO_DIR`. The option `setting_sources=[]` leaves user and project settings unloaded, so the runs are self-contained.

```python
from claude_agent_sdk import ClaudeAgentOptions, query

opts = ClaudeAgentOptions(
    model="claude-haiku-5-5", cwd=DEMO_DIR, max_turns=1,
    allowed_tools=[], setting_sources=[], permission_mode="default",
)
for p in [
    "Give me three name ideas for a CLI tool that manages git worktrees.",
    "Explain the difference between a mutex and a semaphore in one paragraph.",
    "Write a haiku about merge conflicts.",
]:
    async for msg in query(prompt=p, options=opts):
        pass
```

**Listing.** One call scans the project's transcript directory and returns metadata per session.

```python
from datetime import datetime
from claude_agent_sdk import list_sessions

for s in list_sessions(directory=DEMO_DIR):
    modified = datetime.fromtimestamp(s.last_modified / 1000).strftime("%H:%M:%S")
    print(s.session_id[:8], s.summary, modified, s.git_branch or "-", s.tag or "-")
```

**Reading the output.** Results are sorted newest first, so the haiku conversation, which ran last, takes the top row and the worktree conversation comes third.

Every `s` is an `SDKSessionInfo`. The object offers a display summary, a last-modified timestamp, the git branch, the working directory, and any custom title or tag that has been set, which is enough to draw a picker row. The code divides `last_modified` by 1000 before passing it to `fromtimestamp`. No tag has been assigned to these new sessions, so the `or "-"` fallback prints a dash in that column.